When a restart cuts off a Claude Code turn and the turn is continued under `CLAUDE_CODE_RESUME_INTERRUPTED_TURN`, an application built on the TypeScript Agent SDK needs to know whether a reply or result belongs to the interrupted attempt or to the continuation. Claude Code marks the continuation with a short lowercase token such as `interrupted_turn`, which gives the reason the turn is continuing. That token arrives in the `resume_reason` field, available from Agent SDK v0.3.268 onward.